MCP Sampling, the Model Context Protocol feature through which servers request language model completions via clients, was deprecated in protocol version `2026-07-28`. The change is recorded in SEP-2577. Deprecation does not remove it immediately: the MCP feature lifecycle policy keeps Sampling in the specification for at least twelve months after the release of that revision, and only after that period does it become eligible for removal.